**Incident runbook: a customer's OAuth token turned up in a log**

Use this runbook when a token for a Linked billing customer (Claude Platform OAuth, beta) has leaked. The customer's connection ties their Claude organization to their user profile, and it has a refresh token if they approved `offline_access`.

**No refresh token, access token leaked.** Normally such a connection isn't unlinked: you send the customer to approve again with the same `scope` and receive a new access token. A leak is the exception. Approving again doesn't revoke the old access token, so unlink first.

**Refresh token leaked.** Link the customer again. For an active connection with a refresh token, that always means an unlink followed by a new approval. Billing through the connection stops between the unlink and your new code exchange, so agree on a time first with someone who has the Admin or Billing role at the customer.

To unlink from Python, use `httpx2`, which ships with the Anthropic SDK. The client assertion is a JWT in the file named by `CLIENT_ASSERTION_FILE`.

```python
import os
from pathlib import Path

import httpx2

def unlink(connection_id):
    jwt = Path(os.environ["CLIENT_ASSERTION_FILE"]).read_text().strip()
    response = httpx2.post(
        "https://auth.claude.com/v1/oauth/revoke",
        json={
            "connection_id": connection_id,
            "client_id": "clid_01ABcDeFgHiJkLmNoPqRsTuV",
            "client_assertion_type": "urn:ietf:params:oauth:client-assertion-type:jwt-bearer",
            "client_assertion": jwt,
        },
        timeout=10,
    )
    if not response.is_success:
        raise RuntimeError(f"Revoke failed: {response.status_code} {response.text}")
    return response.json()["revoked_connection_ids"]
```

**Related triggers.** A connection with a refresh token also needs linking again when:

- the refresh token or the code exchange's response was lost;
- the refresh token nears its 1-year expiry;
- the operator service account changed and you use this customer's OAuth tokens;
- a refresh returned `invalid_grant`, or a failed refresh made you stop refreshing. Rule out a suspension and a cause on your side before acting on this one.